An advisor heading into an estate meeting should see what has moved, and what hasn't, since the last conversation before studying how the accounts compare with the plan today. To give that view, Claude is instructed to pull the latest meeting notes and any open estate-related action items, covering trust funding, account titling and beneficiary designations, from the household's CRM, and to place that recap first in the brief. This is Step 1, "Since We Last Met — CRM Context," of the `estate-and-tax-brief` skill in Anthropic's Claude for Financial Advisors plugin.